Because an agent or its environment may itself be compromised, Anthropic's Zero Trust for AI Agents guide says control over which tools an agent can call should exist in two places: in allow/deny permissions at the agent level, and again outside the agent. Instead of permitting any tool that becomes available, each agent function gets an explicit list of permitted tools, and calls to anything else are refused under a deny-by-default approach. The guide's name for this practice is tool allow-listing.